`docs:write:file_uploads`, or its variant `docs:write:file_uploads:admin`, is the granular OAuth scope for the Zoom Docs endpoint Create file upload for docs import or attachments. The Zoom plugin in Anthropic's knowledge-work-plugins repository also lists the Docs Import endpoints in `granular-scopes.md`: Create a new file by import uses `docs:write:import` or `docs:write:import:admin`, and Get file import status uses `docs:read:import` or `docs:read:import:admin`.